A wedding planner's assistant once told 150 guests the wrong venue, and the message could not be recalled. The assistant is an agent on the Claude API with shell access, and its developer now wants a human to approve risky steps without approving everything.

Actions that require gating at a security boundary are natural candidates for dedicated tools, and reversibility is a useful criterion for picking them. Hard-to-reverse actions, such as external API calls, sending messages and deleting data, can be gated behind user confirmation. The tool's shape decides how easy that is. A `send_email` tool is easy to gate: the harness, the code that handles Claude's tool calls, sees the call and waits for the planner to confirm. The same send written as `bash -c "curl -X POST ..."` is not, because it arrives as an opaque command string. Drafting a seating chart is reversible and can stay in bash.